The head of a restaurant kitchen wants one standing prep checklist in Slack for his cooks. The list has to be written once, changed whenever the menu shifts, and checked before each change so that nothing is dropped by accident. He wonders whether Claude could take part in all three stages or only in the first.

The Slack connector for Claude covers each stage with its three canvas tools, which work on Slack canvases:

```
slack_create_canvas
slack_update_canvas
slack_read_canvas
```

`slack_create_canvas` makes a new canvas, which fits the first version of the checklist. `slack_read_canvas` reads a canvas, so its current contents can be fetched, and `slack_update_canvas` updates one when the menu changes. These three are part of the 11 tools shown on the Slack connector's listing in the Claude marketplace, where Add to Claude is the link for adding it.